**How do I set one timeout for everything in the Anthropic Java SDK?**

Set it on the client builder with a `java.time.Duration`. The value becomes the default for all method calls made through that client:

```java
import com.anthropic.client.AnthropicClient;
import com.anthropic.client.okhttp.AnthropicOkHttpClient;
import java.time.Duration;

AnthropicClient client = AnthropicOkHttpClient.builder()
    .fromEnv()
    .timeout(Duration.ofSeconds(30))
    .build();
```

Without this, non-streaming requests to the Claude API time out after 10 minutes. Pick the number with streaming in mind, because a whole-request timeout like 30 seconds also ends a stream that runs past it. When only a single call needs a different limit, pass `RequestOptions` with a `timeout` to that call.